Jonas signs in to Claude Code with an API key from his organization's console account. Months ago he tried a launch option, gave up because it did not work with that kind of sign-in, and left a note in the team wiki telling others not to bother.

The option was `--channels`, and the note is out of date. Claude Code 2.1.128, released May 4, 2026, made `--channels` work with console (API key) authentication. One condition matters here: console organizations with managed settings must enable it explicitly. Jonas's company does use managed settings, so he asks the administrator to set:

```
channelsEnabled: true
```

Once that is in place and `claude --version` shows 2.1.128 or later, he can start Claude Code with `--channels` under his API key.